# From design step to hours: the sequence in Chain 1

Chain 1 of the claude-for-manufacturing plugin (anthropics/claude-plugins-official) runs from RFQ to quote. Across steps 7 to 9, a handoff contract called the geometry estimate, version 1, connects two skills. The order of events matters, because hours appear only late.

**Step 7, the design step.** The `rfq-to-quote` skill emits the geometry estimate, or an estimator types it by hand. It sets out how the plant would make the part according to the customer's drawing: stock, datums, each feature with its driving tolerance, setups and the list of operations.

**Before Gate 3.** The estimate exists but contains no hours, rates or prices. The contract explains the omission by calling hours derived from a model nobody has confirmed "a guess with a decimal point". If the estimate grew an hours column, an unconfirmed model could price a job.

**After Gate 3, the hours step.** The `quote-build` skill consumes the estimate in one of two ways:

- When no routing exists for this part and revision, it derives hours from the estimate.
- When a routing does exist, it cross-checks that routing against the estimate.

**The exception.** Some lines never get an estimate. When `geometry_path`, the field that classifies what geometry a line came with, is `none`, the package contains no geometry, as with a repeat part named by number only. Such a line is priced from its routing or actuals, again after Gate 3, or else a question goes back to the customer.